**I thought `name` was the label users see for an MCP server. Why is there a `title` too?**

Past specs did use `name` as a display name. In the Model Context Protocol (MCP) 2026-07-28 `Implementation` interface, which describes an MCP implementation, the two fields have separate jobs. The required `name` is intended for programmatic or logical use, and it serves as a display name only as a fallback when `title` is absent. The optional `title` is for UI and end-user contexts, and it should be easy to understand even for people who don't know the domain's terminology.

```json
{
  "name": "ExampleServer",
  "title": "Weather Lookups",
  "version": "1.0.0"
}
```

Here a client would show "Weather Lookups" to the user.